# Troubleshooting: a transcript is still present after a Managed Agents outcome ended

**Symptom.** A Claude Managed Agents session ran an outcome, the beta feature in which a grader checks the agent's work against a rubric. The `span.outcome_evaluation_end` event reported `satisfied` and the session moved to `idle`, yet the transcript still exists.

**Cause.** This is the designed behavior. Sessions in Managed Agents hold state, and a transcript remains until you delete it. After the final evaluation, the session can carry on as a conversation or take a new outcome, and it keeps the history of the earlier one.

**Resolution.** Delete the transcript once you have no further use for it. Reaching `idle` does not do that for you.

## Related questions

*Does zero data retention (ZDR) clear the transcript?*
Outcomes fall outside ZDR eligibility. The one carve-out is for Managed Agents that are self-hosted and under Legacy ZDR.

*Is some other part of Managed Agents eligible for HIPAA, even if outcomes are not?*
No. The lack of HIPAA eligibility holds for Managed Agents as a whole and extends to all sub-features, outcomes among them.

*Do these terms concern only session calls?*
They reach further than `/v1/sessions`. The same status also applies to `/v1/agents` and `/v1/environments`. On each of the three endpoints there is no HIPAA eligibility, and ZDR eligibility is limited to the self-hosted Legacy ZDR case.